`/ip-legal:cease-desist` belongs to the ip-legal plugin in Anthropic's Claude for Legal repository and works in either direction: it drafts a cease-and-desist (C&D) letter, or it triages one that the user received. `/ip-legal:takedown`, in the same plugin, covers three tasks, namely a DMCA notice, response triage, or a §512(g) counter-notice. Both commands produce drafts for attorney review, not legal advice.